**Why `HKCU` keys must move to `HKLM` first**

On Windows, Claude Desktop stops reading user policy (`HKCU`) altogether as soon as a value exists in machine policy (`HKLM`). Settings left under `HKCU` would then have no effect. An administrator who is about to enable preinstalled programs for SSH hosts, meaning the remote server and Claude Code, therefore transfers those user-policy keys to `HKLM` beforehand. With that done, a `REG_DWORD` with the value `1` turns on `sshHostProgramsPreinstalled`.